A public library's developer copied a sample address ending in `/mcp` to reach the private hold-queue service, and Claude's calls hit a route the service doesn't serve. He searches the connection settings for a way to rewrite the path.

The fix belongs in the URL. With MCP tunnels on Claude Platform (research preview), a private Model Context Protocol (MCP) server is addressed at the host `<subdomain>.<your-tunnel-domain>`. The path after it is decided by the upstream server and not by the tunnel, since the proxy (the routing component in your network) passes the path along untouched.

`/mcp` is where FastMCP's `streamable-http` transport serves. Other servers might answer at `/` or at a custom path, so he checks the hold-queue server's documentation. If it serves at the root, the address becomes `https://holds.YOUR_TUNNEL_DOMAIN_HERE/`.